**What exactly can a Claude Tag channel manager touch?**

Only the Slack channels assigned to them. There they can create an access bundle for the channel, edit credentials or plugins in a bundle created for it, and set the default model, repositories (only ones their own GitHub account is an admin of), channel instructions, and **How Claude participates**. Bundles that an Owner or Claude Tag admin created, or that other channels share, aren't editable.

A channel manager can't pair a workspace, edit a bundle's repositories, domains, or instructions, add, delete, or change channel rules, set guest channels to **Full access** or back to **Inherit**, change other scope page settings such as the **Enable Claude Tag** switch, or add another channel manager.